A screenshot upload is how a user gets Claude to style a battlecard, a sales reference card about a competitor, in the company's own branding. The image can show the company's website or its sales materials. From it, Claude matches the battlecard to the brand's colors and fonts. This step is only needed when the user wants the card to carry the brand's look.